**Q: After I change a Plugin's version through the API, what comes back? I'd like to log the result.**

A successful call to Update Plugin (`POST /v1/organizations/plugins/{plugin_id}`, in the Claude Enterprise Plugins API) answers with HTTP 200 and a `BetaPlugin` object whose `type` is `plugin`. Useful fields to log include `served_version_id`, `served_version_pinned` and `latest_version_id`, along with `content_scan`, `components`, `owner` and `marketplace_id`. An excerpt of a response:

```json
{
  "id": "plugin_01JyHfbRkZvD1gW7oTqXc3Ne",
  "latest_version_id": "pluginver_01KaZmQpRsTuVwXyZ2b4c6d8",
  "marketplace_id": "marketplace_01HxQ3v9KpZ2mTn8RwLc4Ys7",
  "owner": {
    "type": "organization"
  },
  "served_version_id": "pluginver_01K9wPcHd4Rm2Tx8Vq6Ln3Sb",
  "served_version_pinned": true,
  "type": "plugin"
}
```

The served and latest versions are separate fields and can hold different IDs, as they do here.